# Test plan: a parser for Claude web fetch responses

**Scope.** Our service parses Messages API responses from `claude-opus-5-6` that use the web fetch tool. We are changing the tool definition to the following and need fixtures for each response shape:

```json
{
  "type": "web_fetch_20260318",
  "name": "web_fetch",
  "response_inclusion": "excluded"
}
```

`response_inclusion` requires `web_fetch_20260318` or later and defaults to `"full"`. We chose `"excluded"` because the workflow never uses raw page content.

**Fixture 1: direct fetch.** Build `content` in the order of the basic example response: a text block announcing the fetch, a `server_tool_use` block named `web_fetch` with the `url` in `input`, a `web_fetch_tool_result` block whose `tool_use_id` matches it, and finally the analysis text blocks (with citations if enabled). The parser must accept all of these, because results of direct calls are returned in full under either setting.

**Fixture 2: fetch consumed by finished code.** With dynamic filtering, Claude runs code that filters fetched content before it enters the context. When that code execution call completes in the same response, `"excluded"` removes the nested `server_tool_use` block together with its result block. The parser must not treat the missing pair as a failure.

**Fixture 3: code that paused.** A code execution call that paused before completing still yields its fetch results in full. Assert that we keep these blocks and send them back in the next request, which is why the API returns them.

**Not to be asserted.** No test should expect token usage to fall after the change. Claude reads the code's output rather than the nested fetch blocks, so removing them from the response leaves token usage unaffected.